Build scripts for a video-subtitling tool assume the code lives in a folder called `app`, but the GitHub project is named `subtitle-studio`. The developer's workaround is a first instruction that tells the agent to move the folder.

A field on the `github_repository` resource in Claude Managed Agents (beta, header `managed-agents-2026-04-01`) removes that step. `mount_path` chooses the directory under `/workspace` into which the repository is cloned. It is optional, and the default is `/workspace/<repo-name>`, which for this project means `/workspace/subtitle-studio`. To land in `app`, the Python entry in the session's `resources` list reads:

```python
{
    "type": "github_repository",
    "url": "https://github.com/org/subtitle-studio",
    "mount_path": "/workspace/app",
    "authorization_token": "ghp_your_github_token",
}
```

The chosen directory sits under `/workspace`. Java and PHP call the field `mountPath`, and C# and Go call it `MountPath`.